**Q: What actually lands in the bucket we connect for EFS, and what do we lose if it isn't set up to receive it?**

When a platform offers Enterprise Frontier Safeguards (EFS) to its customers on Claude Platform, the bucket it connects has to be able to receive two kinds of content: Transcripts and Safety Cases. Transcripts are readable copies of prompts and responses. Without a bucket that can take both, you get no Safety Cases for requests that carry a user profile ID. The bucket step is skipped, along with creating the EFS workspace, only when all of your customers hold their own key and bucket.